**`CallError` variants as the basis for branching (Claude API Rust SDK)**

`CallError` is the error type that a Rust program matches when a request such as `client.messages().create(params).await` fails. The Claude API Rust SDK retries failed requests on its own, so the program's job is to classify what comes back. Two things are meant for that: the variant, such as `CallError::Api` or `CallError::Timeout`, and the `kind()` of an API error.

```rust
Err(CallError::Api(error)) if error.kind() == ApiErrorKind::RateLimit => {
    eprintln!("Rate limited: {error}");
}
```

The message text can be printed, as above, but it should never decide which branch runs.